# Worked Example: From Zoom Recordings to Support Analytics

A developer has support calls stored as Zoom-managed recordings. The goal is to tag those calls with an in-house tagging flow and feed the results into operational analytics. Two scenarios from the `scribe` skill, the Zoom Scribe transcription skill in the partner-built Zoom plugin for Claude, cover this case.

**Does re-transcription fit?** The skill gives three typical reasons for exporting Zoom recordings and transcribing them again. A team may need its own retention or search pipeline, may need transcript settings that differ from Zoom-managed defaults, or may want to enrich recordings with its own summarization or tagging flow. This developer's goal matches the third reason.

**Which skills do the work?** For re-processing Zoom-managed recordings with custom transcript settings, the plugin chains two skills:

- `zoom-rest-api` fetches or downloads the recordings.
- `scribe` transcribes the exported media.

**What happens after export?** The customer support voice-to-insights pipeline is meant for support call recordings that should feed operational analytics instead of stopping at raw transcript text. Applied here, its four steps are:

1. Ingest the call recordings, in this case as exported meeting assets. Storage is the other possible origin.
2. Transcribe them with `scribe`.
3. Store each transcript together with speaker and timing metadata.
4. Run sentiment, keyword, escalation or QA logic in the developer's own pipeline.

**Where is the boundary?** The skill attaches a guardrail to this pipeline: keep `scribe` focused on transcription. If the developer later adds sentiment analysis, keyword detection or scoring, that work goes in downstream services and runs after the transcript has been generated.